Marisol sells handmade ceramic planters on Amazon, and she already uses Claude to draft supplier emails. She wonders whether the same assistant could work with her actual seller account, so that she can stop describing her business from memory in every conversation.

A plugin on the Claude marketplace is built for that. It is called Amazon Selling Partner, and it connects a seller's Amazon Seller Central account to Claude. Its marketplace page has an "Add to Claude" button for adding it. Once the connection exists, the listing says, she can ask Claude about her sales, inventory and listing performance.

One condition matters for her planning: the Amazon Selling Partner plugin is currently in beta. Marisol can link her Seller Central account to Claude through it, knowing that it is a beta release.